A baker who sells wedding cakes from a small kitchen has no website and no patience for learning a site builder. She wants to describe what she needs in a conversation and end up with working pages and a web address of her own.

The Claude marketplace has a plugin for this, listed as "Wix: AI website builder & custom domains". With it, a user builds an entire website and buys a domain directly from the chat. The method is to ask for the website wanted and include all the functionality it needs. According to the Wix listing, the result is a complete, business-ready site generated in minutes.

The baker would install the Wix plugin, describe her cake business and the features her site must have, and purchase the domain in the same chat.